# Comparison: what the three math tiers share and where they differ

Anthropic's `k12-lesson-differentiation` skill has Claude build Below, At and Above versions of one lesson. Its math reference fixes some features across the tiers and lets others vary.

**Shared by all tiers.** Under rule R6 the problem context, the core question and the structural challenge that the standard targets must not differ. Numbers are the same by default, with one exception: the Below tier may get different numbers if the mathematical structure is fully preserved, which rules out swapping fractions for whole numbers. All three worksheets also carry the anchor activity, a standard-aligned task for early finishers that is not busywork. It is written for students in `shared.anchor_activity`, and describing it only in the teacher plan is a failure.

**Allowed to differ.** Worksheet scaffolds, teacher conferring supports and extension prompt depth can change by tier. Each tier also has its own entry point in the Concrete–Representational–Abstract (CRA) sequence.

| Tier | Starts at | Moves to |
|---|---|---|
| Below | Concrete (manipulative or physical model) | Representational (diagram, visual model) |
| At | Representational | Abstract (symbolic, numeric) |
| Above | Abstract | Connection (generalization, structural insight, forward standard) |

**Specific to Above.** An extension has to demand new thinking that the at-level student isn't already doing. Four types pass: a new cognitive operation (analyzing, evaluating or creating where the at-level applies, a Bloom/DOK shift); structural insight (generalization, equivalence or an inverse relationship); a forward-standard preview of a real concept from a higher grade; or an open generative task, in which the student writes a problem, designs a counterexample or constructs an argument from scratch. A notation swap alone, more of the same, or a restatement is rejected.